**How does Claude Code decide what to do after my hook script finishes?**

*I just wrote my first hook. Does Claude Code care how the script exits, or does it just run it and move on?*

It cares. Once a hook's run ends, Claude Code reads the exit code to decide whether to continue with whatever triggered the hook, for example a tool call or a submitted prompt. The result falls into one of three outcomes. Exit code 0 is a success. Exit code 2 is a blocking error, which stops the action on events that can block. Any other code, or another kind of failure such as a script that can't start or prints invalid JSON, is a non-blocking error. What the hook prints to stdout can also change the outcome, and some events, such as `WorktreeCreate`, follow their own rules.